**`/code-review` (Claude Code terminal)**

`/code-review` is a command in the Claude Code terminal that reviews the diff. It does the review in a fresh subagent, a separate agent to which Claude Code delegates work, and that subagent hasn't seen your conversation. The result is a check carried out by someone who didn't write the code.

```text
/code-review
```